**Audit logs, timeouts and error messages in out-of-band MCP flows**

Payment flows and external authorization can take minutes or never complete if the user abandons them. Timeout mechanisms for elicitation requests are recommended on both the MCP client and the MCP server, along with logging security events for audit purposes and giving clear error messages when a security failure occurs. This shared "should" list applies to URL mode elicitation, which directs users to a browser URL, and comes from Model Context Protocol proposal SEP-1036, created 2025-07-22. As a Final proposal, it leaves out changes made after finalization.